An insurance-claims tool sends damage-photo analysis to an outside server, where jobs run for hours. One morning the jobs are cancelled, and a pending question to an adjuster has been closed unanswered. The session had reached its spending limit overnight.

The tool runs on Claude Managed Agents (beta, header `managed-agents-2026-04-01`) with async tools. The long jobs are MCP Tasks, calls that an MCP server runs beyond the usual MCP tool time limit. At a session budget's cap, open calls can normally continue, but MCP Tasks have an exception. When they are the only calls running on a thread, the server cancels them and ends the scripts that made them.

It also closes every open call of those scripts, including calls that wait on the developer's application. The adjuster's question belonged to one of those scripts, so it was closed with the rest.